**Worked example: connecting a Hotmail account to find a shared file**

Priya is on Claude's Pro plan and wants Claude to find a trip budget that a friend shared with her. She connects her Hotmail address through the Microsoft 365 connector's personal account option, which is offered on Free, Pro, Max, and Ultra plans but not on Team or Enterprise.

At consent, the connector requests these Microsoft Graph permissions:

- Profile and continued access: `User.Read`, `offline_access`
- Mail: `Mail.Read`, `Mail.ReadWrite`, `Mail.Send`
- Mailbox settings: `MailboxSettings.Read`, `MailboxSettings.ReadWrite`
- Calendars: `Calendars.Read`, `Calendars.ReadWrite`
- Files: `Files.Read.All`, `Files.ReadWrite.All`
- People: `People.Read`

Her sign-in additionally requests `openid` and `email`, which is why Claude receives her Hotmail address. Her password is a different matter: the connector doesn't see it and doesn't store it. The credentials for the connection are encrypted, and Anthropic's backend infrastructure manages them.

Priya then asks Claude for the budget. She has no SharePoint site, yet the relevant tools are the ones named `sharepoint_*`. With a personal account, those tools point at the person's own OneDrive, including shared items that the person has added to it. Priya added her friend's file to her OneDrive earlier, so it falls within their scope.

`Sites.Read.All` doesn't appear among the permissions she granted, and it isn't needed here, because the `sharepoint_*` tools don't use it for personal accounts.